**Empty responses during an async tool call**

An empty response is one whose `content` has no blocks. On the Claude API, the response that ends Claude's turn while an async tool call (a custom tool call answered with `"status": "running"`) is unfinished can be empty. A loop that saves each response should test for this case and omit the response from `messages`. Keeping it isn't rejected: the API accepts it with the late result after it. Claude might then call the `wait` tool, though, and fail to report the result.